A solutions architect at a ticketing firm suspects that a template would hand every team the same design, whatever it asked for. A customer quoted in Anthropic's article "Building commerce agents with Claude" reported otherwise about Anthropic's commerce blueprint, which contains a shopping agent and a merchant agent and is customized with Claude Code. Its engineers had both agents running locally in well under an hour, with live conversations working on the first attempt. "We ran the Claude Code workflow twice and got two different architectures back, each designed to what we'd asked for," the customer said. For a team starting from scratch, it added, that turns days of agent scaffolding into hours. These timings and results are that one customer's account of its own trial.